**Q: Give me the short recipe: what does it take to confine a Claude Managed Agents agent to a handful of sites?**

You need a header and a list.

1. Send the `managed-agents-2026-04-01` beta header, since Managed Agents is in Beta.
2. Set `allowed_domains` on the `web_search` and `web_fetch` entries of the agent toolset. To exclude hosts instead of permitting them, use `blocked_domains`.

Three limits apply to what you list. A list can hold up to 64 domains, each domain must be ASCII, and a `web_fetch` domain must not include a path. So `docs.example.com` fits a `web_fetch` list and `docs.example.com/guide` does not.

This is offered for all models on the Claude API, Claude Platform on AWS, and Claude Models on Google Cloud (Anthropic managed).